Basing portfolio answers on live positions and today's market, instead of on a model's best guess, is the aim that Omega Point states for its listing on the Claude marketplace. The method is to give Claude the risk and performance analytics already behind the company's institutional dashboards. Claude runs those analytics and reasons over the user's portfolio directly through the Omega Point connector.